**Q: Should I strip metadata out of JSON tool responses, the same way I do for Markdown?**

No, JSON output should keep it. In the Node/TypeScript guide of the mcp-builder skill (anthropics/skills repository), JSON is the machine-readable format for an MCP tool's results, and three rules apply. Return complete, structured data suitable for programmatic processing. Include all available fields and metadata. Use consistent field names and types.

Omitting verbose metadata is the guide's rule for the Markdown format, which is meant for human readers, so the two formats differ on this point. The guide covers v1 of the TypeScript SDK, `@modelcontextprotocol/sdk`, and is meant only for projects that already depend on v1.